The datapack-builder skill, in the investment-banking plugin of Anthropic's financial-services repository, allows restructuring charges to be added back to EBITDA only when they are truly non-recurring, as with a facility closure or one-time severance. The specific nature of the charge and the rationale for non-recurrence must be documented. If the company restructures every year, the charges are not added back. The skill's example reads: "2023 restructuring: $3.0M facility closure, documented in source materials, one-time event".